`api_key` has the top rank among credentials given to the beta Claude Platform on AWS client at creation, and it is sent as an `Authorization: Bearer` header. Next is the pair `aws_access_key` + `aws_secret_key`, which signs with AWS Signature Version 4 (SigV4). Third is `aws_profile`, which signs with SigV4 using a named profile. These are the Python names. In this Python example the API key wins over the profile:

```python
from anthropic import AnthropicAWS

client = AnthropicAWS(api_key="YOUR_KEY", aws_profile="dev", aws_region="us-west-2")
```

Each of the three beats the `ANTHROPIC_AWS_API_KEY` environment variable and the default AWS credential provider chain.